Kwame handles IT for a theater company and wants staff to tag a bot in their team chat and get an answer in the thread. He has no wish to maintain a database just to remember which thread asked what.

He can skip it with the `slack/` quickstart, a Claude Managed Agents app in Anthropic's claude-quickstarts repository. It answers `@mentions` in Slack with a threaded reply over a stateless Bun webhook bridge. The Slack event creates a session, which lives server-side, and the channel and thread are stored in that session's `metadata`. The handler acks inside Slack's 3-second window. Later the `session.status_idled` webhook reads the metadata back and posts the reply. Since the session itself records where the answer belongs, the bridge runs with no database and no held connection.